**We're planning refusal handling for a Messages API service on Claude Platform on AWS. What's the model coverage, and is Mythos part of it?**

Mythos is not part of it: the classifier refusal list for the Messages API on Claude Platform on AWS includes no Claude Mythos model. The nine models it does cover, with the status Available, are Claude Fable 5.2, Claude Fable 5.1, Claude Fable 5, Claude Opus 5.6, Claude Opus 5.5, Claude Opus 5, Claude Sonnet 5.6, Claude Sonnet 5.5 and Claude Haiku 5.5.

With any of those nine, a safety classifier (a check on requests and responses) can decline a request. Your service detects this by `stop_reason` being `refusal` in an HTTP 200 response, and `stop_details` carries the explanation.